Who operates the platform is the question that separates two ways of reaching Claude that are easy to confuse. One is a third-party platform, classed with Microsoft Foundry and Google Cloud Vertex AI, and that one is Amazon Bedrock. The other is run by Anthropic itself and offers same-day parity, and it is called Claude Platform on AWS, or P-AWS. As an example of the gap, `inference_geo` works on P-AWS but not on Bedrock.